**Keeping buggy code apart from documentation when asking Claude to debug**

Documentation often contains code samples of its own, so a debugging request that pastes a program and its docs in one unbroken stretch forces Claude to guess where the buggy code ends and the documentation begins. Separating the two removes the guesswork. In this Python example, each kind of content gets its own wrapper:

```
<my_code>
from datavortex import Pipeline, DataSource

def process_data(input_file, output_file):
    pipeline = Pipeline()
    source = DataSource.from_csv(input_file)
</my_code>

<docs>
# Creating a data source from data vortex
csv_source = DataSource.from_csv("data.csv")
</docs>
```

The XML tags `<my_code>` and `<docs>` let Claude readily tell the debugging target from the reference text.